Go 1.24 became a requirement for Anthropic's Go client library on 2026-06-05. A team still compiling with an earlier Go version needed to update its toolchain to meet that requirement when upgrading past 1.46.0 (2026-05-28), since the next release, version 1.47.0 of the Anthropic Go SDK, is where the change took effect.